List Workspaces For Service Account is a beta organization endpoint of the Claude API. It returns the workspaces that one service account is a member of. The request is an HTTP GET on this path, where `{service_account_id}` is replaced by the ID of the service account:

```
GET /v1/organizations/service_accounts/{service_account_id}/workspaces
```

Callers authenticate with an OAuth access token that carries the `org:admin` scope, since Admin API keys are not accepted here. Memberships come back only while the service account is active.